Three weeks separated the decision to use Claude from its full deployment at Vambe, and production use began sooner, within two weeks. The Claude Platform customer case study gives this timeline for the Chilean company, which builds conversational AI for mid-sized businesses across Latin America.